An archive of data pulled from Anthropic's Compliance API should let a later reader trace any single record back to the request that fetched it. Four stored facts make that possible: which endpoint served the record, which query parameters were used, when the run took place, and a content hash of the record itself. Together these values are the record's provenance metadata, and saving them alongside exported records is the recommended practice for chain of custody.